**Review comments on a minute-by-minute chart query**

A pull request adds a chart of request volume built on Claude Platform's Usage and Cost Analytics API (beta). The author wants a week of per-minute points running left to right, and proposes this query:

```
GET /v1/organizations/analytics/usage?starting_at=<seven days ago>&time_bucket_width=1m&group_by[]=model
```

**`ending_at` is missing.** `time_bucket_width` accepts `1m`, `1h` or `1d`, and using any of them requires an end time. Dropping the width is no fix for a chart: there is no default width, and the response would collapse to one row per model for the entire range.

**The span is too long.** Minute buckets cap a request at 24 hours. Either send seven one-day requests or switch to `1h`, which falls under the general 31-day maximum. In both cases the required `starting_at` has to be 2026-01-01 or later and inside the last 456 days.

**The order is not chronological.** Rows are ranked by `order_by`, largest first. Ask for `order_by=time` to get a series. That starts with the newest bucket, so add `order=asc` for a chart that begins with the oldest.

**Gaps are unhandled.** An empty bucket produces no row, so the plotting code must not assume evenly spaced points.

**The cross-check can drift.** The author's test compares the chart's sum with an unbucketed total. Both ends of a range round down, to the UTC bucket boundary when a width is set and to the hour otherwise. A start of 09:37 stays put with `1m` buckets and becomes 09:00 in the unbucketed read. Pick ends that neither read shifts.

The hourly version, with both ends on whole hours:

```
GET /v1/organizations/analytics/usage?starting_at=<start>&ending_at=<end>&time_bucket_width=1h&group_by[]=model&order_by=time&order=asc
```